Imagine that a request for an end customer is refused, yet their Claude Platform user profile lists no open restriction or ban. That combination is possible, because Anthropic can refuse for reasons the enforcement fields leave out. Any question you send Anthropic about it should give the profile's ID along with the request ID. Showing no open action is all that an `enforcement_status` of `unrestricted` reports.